`1dff5fe4` and `acf4766b` are the two key hashes in Anthropic's published key fingerprints table for the Access Transparency log (beta, Compliance API). Both identify keys for signing checkpoints, the signed statements that commit to the log's entries. `1dff5fe4` uses the algorithm `ecdsa_p256_sha256`, has been signing since 2026-08-17, and is the current signing key. `acf4766b` uses `ml_dsa_65` and signs alongside `1dff5fe4` from 2027-02-05.